Marathon weekend is near, and the organizers' race-recap generator on EC2 is getting a smoke-test script. The script already sends the instance's AWS identity token to Anthropic and receives JSON back. Its author has to decide what in that JSON counts as a pass.

The request is the Workload Identity Federation (WIF) exchange, a POST to `https://api.anthropic.com/v1/oauth/token` that trades an identity token issued by AWS STS for a Claude API access token. The exchange has succeeded when the response contains an `access_token` that starts with `sk-ant-oat01-` and an `expires_in` value. That value is measured in seconds, so the script should read it in that unit.

The script can test for the prefix and for the presence of `expires_in`. If the exchange fails with an opaque `401` `authentication_error` and the message `Authentication failed`, the deny reason is on the Claude Console's authentication history page.